Telling whether a tool call will alter an account on the Faraday customer context platform comes down to its prefix. A name matching `create_*`, `update_*` or `delete_*` marks a write tool that changes the account, while `list_*` or `get_*` marks a read tool that returns configuration and statistics. Reading the catalog or configuration yields field metadata and counts rather than raw consumer records, the listing states. These conventions belong to the Faraday connector in the Claude marketplace.